**Reviewing a teammate's pull request: their client-side tool search replies to Claude with a `tool_search_tool_result` block "for consistency with the built-in one." Approve?**

Request changes. `tool_search_tool_result` is the server-side format used internally by Anthropic's built-in tool search tool. A custom implementation on the Claude API always returns a standard `tool_result` whose content consists of `tool_reference` blocks, each naming one discovered tool:

```json
{
  "type": "tool_result",
  "tool_use_id": "toolu_your_tool_id",
  "content": [{ "type": "tool_reference", "tool_name": "discovered_tool_name" }]
}
```

Check one more thing in the review. Each tool that the search can reference needs a corresponding definition in the top-level `tools` parameter, normally marked `defer_loading: true` so that it loads only once discovered.